# Choosing a value for the `skills` option in the Claude Agent SDK

The Claude Agent SDK discovers Agent Skills, which are `SKILL.md` files on disk that extend what Claude can do. The `skills` option on `query()` then determines which of them Claude can invoke in the main conversation. There are four choices.

| What you want | What to pass |
|---|---|
| The same behavior as the Claude Code CLI | Leave `skills` out |
| Every discovered skill, stated explicitly | `"all"` |
| A chosen few | A list of skill names |
| No skills for Claude to invoke | `[]` |

**Omit the option** when the default is fine. Discovered skills are enabled without any configuration, and the Skill tool, which Claude uses to invoke them, is available.

**Pass `"all"`** when Claude should be free to use anything the SDK finds. Use this value instead of a wildcard.

**Pass a list** when the agent has a narrow job. An agent that handles PDF and Word files could be limited to two skills. In Python:

```python
options = ClaudeAgentOptions(skills=["pdf", "docx"])
```

And in TypeScript:

```typescript
const options = { skills: ["pdf", "docx"] };
```

**Pass `[]`** when Claude should invoke no skill on its own.

## What the option leaves open

Skills run in two ways. In the model-invoked way, Claude picks a skill autonomously based on context. In the user-invoked way, you send `/<name>` in a prompt and dispatch the skill yourself. The `skills` option governs Claude's choices in the main conversation. Narrowing the list doesn't restrict dispatch by name, and it doesn't restrict subagents.